# Code review: an `ssh` wrapper for devices that run Claude Desktop

The change places this script first on users' `PATH` on macOS and Linux, and adds a `.cmd` equivalent for Windows. The `sshClientPath` setting, which pins an `ssh` program, stays unset.

```sh
#!/bin/sh
exec /usr/bin/ssh "$@" 2>>"$HOME/ssh.log"
```

**Claude Desktop will pick this up.** With no pinned installation, it runs the first `ssh` on the user's `PATH` for SSH remote sessions. On macOS and Linux it can also run `/usr/bin/ssh`.

**Blocking: the redirect.** With Claude Desktop 4.16336.0 or later on macOS and Linux, a wrapper must leave `ssh`'s standard error untouched, or sign-ins that need a prompt fail. The same rule holds if the script is named in `sshClientPath`. Remove the redirect:

```sh
#!/bin/sh
exec /usr/bin/ssh "$@"
```

**Blocking: the Windows file.** Claude Desktop doesn't run a `.bat`, `.cmd`, or `.ps1` wrapper. The program must be an `.exe` file.

**The wrapper won't see everything.** While `sshClientPath` is unset on macOS or Linux, the script makes the connection, but `/usr/bin/ssh` runs the commands, file transfers, and terminals on that connection.

**On a Mac it can be skipped entirely.** macOS may deny the first `ssh` access to the local network, which can happen to an `ssh` that isn't Apple's. Claude Desktop 2.9939.2 or later then connects with `/usr/bin/ssh`, using that program's authentication and `ssh_config` support, and the script doesn't run for that connection.